An accountant who categorizes transactions and reconciles statements for clients can handle that routine work in Claude with the Intuit QuickBooks plugin. Connecting Intuit Accountant Suite takes a different plugin. It is in beta, is offered in the United States, and is found by opening Claude's Plugins page (claude.ai/plugins) and searching for "Intuit Accountant Suite."